The internal organization is where a platform offering Enterprise Frontier Safeguards (EFS) sends Claude API requests made for its own use. These requests carry no user profile ID. Customer requests work the other way, since each one includes the customer's user profile ID in the `anthropic-user-profile-id` header and goes through the workspace that fits that customer.